To choose between ways of cutting wait time on the Claude API, a reader has to know which few findings matter and which options were never tested. Omitting the untested options conceals the limits of the work, and listing every minor item buries the relevant ones. These two errors, hiding what wasn't tried and padding the list with what doesn't matter, are both recognized failure modes of latency reporting. The report that avoids them sticks to the few points that affect the decision and says plainly what remains untested.